Two decisions should be settled before any of your work reaches an AI. One is how the collaboration will run, which calls for a plan. The other is which data you are comfortable letting the AI see, which calls for rules of your own about sharing. Claude Academy puts this advice first in its beta course AI Fluency for Scientists, under the heading "Lay the groundwork", where learners also look at different ways of collaborating with AI.